**We've got budget to build a handful of Agent Skills and no list yet. Where does planning start?**

Start from workflows. Look for work that is repetitive, work that is error-prone, and work that requires specialized knowledge. A report rebuilt by hand every week fits the first trait, a data validation task where mistakes keep slipping through fits the second, and a procedure only a few experts know fits the third. Next, map those workflows to organizational roles such as sales, engineering or finance, and determine which ones are candidates for Skills. That completes the planning stage of the enterprise Skill lifecycle; creation and review, testing, deployment, monitoring, and iteration or deprecation follow.